Can a file write and a file edit from the same thread run at the same moment once parallel calls are allowed? The developer of a textbook typesetting agent asks this after setting `max_concurrent_calls` above 1 on `EnvironmentWorker`, the SDK worker for self-hosted environments in Claude Managed Agents (beta).

They cannot, in either kind of session. Ordinarily, the higher limit lets different session threads overlap, while the calls inside any one thread still run one at a time. A session with async tools loosens that rule: there, only calls to the same built-in tool run one at a time. For that purpose `write` and `edit` count as one tool, so they still take turns. The option is `maxConcurrentCalls` in TypeScript and `MaxConcurrentCalls` in Go, and any value above 1 requires tools that are safe to call concurrently.